**Cowork tasks and Claude Code tasks compared: coverage in the Claude Compliance API**

Two kinds of scheduled task run in the cloud, and the Compliance API treats them differently. The relevant resource is the remote session list, part of the read-only remote session endpoints. These endpoints are available only to Claude Enterprise organizations, and coverage of some products is in beta.

| Kind of task | Does the remote session list return its cloud runs? |
| --- | --- |
| Cowork scheduled task | Yes |
| Cowork scheduled task created in the unified Claude experience | Yes |
| Claude Code cloud scheduled task | Not for most runs |
| Claude Code cloud scheduled task, for a run that belongs to a project in the new projects experience | It can |

The first two rows share one answer. Creating a Cowork task in the unified Claude experience does not take it out of coverage, so the remote session list is the place to find what the task did in the cloud.

The last two rows call for caution. An export built on this list misses most Claude Code cloud scheduled runs. The project exception says that a run can be returned, which is weaker than a promise that it will be.

A user's choices in the scheduled task form can decide which row applies. Adding a repository, a GitHub event trigger, or an API trigger creates a Claude Code cloud scheduled task. Those three are examples and not an exhaustive list.

Being listed is also not permanent. When a user deletes a Cowork task, the sessions started by its runs go with it, and the Compliance API offers no way to get them back.